An internal market research bot fails whenever it tries to look something up online. The developer is puzzled, because the Claude Models API lists `server_tools.web_search.supported` as `true` for the model in use.

That flag describes the model. The `server_tools` capability reports whether a model accepts the web search and code execution tools, and a `true` value for a tool means at least one version of it is accepted. Organization settings are a separate matter, and they can make a request fail even though the tool is reported as supported. An administrator can disable web search, for example.

The practical step is to ask the organization's administrator whether web search has been turned off. In code, the bot should treat the capability flag as a check on the model and still handle failures from requests that use the tool.